**Domain allowlist** and **Additional allowed domains** are the controls an Owner uses, after turning on **Allow network egress** in **Organization settings > Capabilities**, to open more hosts to the virtual machine where Cowork (local mode) runs shell commands. **Domain allowlist** selects a preset list of domains, and **Additional allowed domains** takes each further domain the organization needs. With the HIPAA configuration applied, a Claude Enterprise organization setting, the **All domains** option of **Domain allowlist** is unavailable.